**What does my code actually do with compaction on demand?**

*New to this. If I turn on compaction on demand in the Claude API, does it kick in by itself? And what do I send on the next turn?*

It doesn't start by itself. With compaction on demand (beta, header `compact-2026-09-04`, top-level `compaction` parameter), you decide when to compact, and you do so by sending a request.

The code you write is called a compaction loop. It requests the summary, which Claude writes on the server, and then swaps it into your history. The API returns a compaction block. On later requests, that block goes first in `messages`, taking the place of the messages it summarizes, so those messages come out of the history you send.